**The `bot_notification` event and its payload**

`bot_notification` is the Zoom webhook event that the Team Chat chatbot example in the Zoom plugin (anthropics/knowledge-work-plugins) treats as a slash command or direct message. The example reads four fields from its payload: `toJid`, `cmd`, `accountId` and `userName`. Of these, `cmd` holds the text the user sent, and it is logged next to the user's name.

```javascript
async function handleBotNotification(payload, res) {
  const { toJid, cmd, accountId, userName } = payload;

  console.log(`${userName} sent: ${cmd}`);
  // ...
}
```